**A weekday project summary from a single message**

Teams that want a summary of the project every weekday can get one by posting a single request in their Slack project channel. An example is `@Claude every weekday at 5pm, post a project digest: what moved today, what's blocked, and what hasn't been touched in three days.` From then on the digest posts each weekday, covering progress, blockers and untouched work. The feature behind it is Claude Tag's scheduled daily project digest.